The gotchas file for the contract-review skill in Anthropic's Small Business plugin uses a mutual NDA (non-disclosure agreement) as its example of boilerplate that should not be flagged. It treats a standard mutual NDA confidentiality clause with a 2-year duration as market-norm. In the Good example, Claude skips the clause and does not flag it. The file says that marking such a clause as a red flag destroys the signal-to-noise ratio.